When an AI assistant needs background on a business, that background can be supplied as a short brief with a defined scope, drawn from authorized facts along with metric definitions and assumptions. Within Business Context Skills - Automations.app, a plugin on the Claude marketplace, the skill listed for preparing such a brief is business-context-agent-brief.